# Anatomy of a computer tool-use block in the beta Messages API

Anthropic's Claude API reference for the beta Messages API defines a computer toolset, a group of actions that work a mouse, keyboard and screen. Each call to one of its mouse actions is represented by a tool-use block, and the block types are built alike. `BetaComputerLeftClickToolUseBlock`, `BetaComputerLeftMouseDownToolUseBlock`, `BetaComputerLeftMouseUpToolUseBlock`, `BetaComputerMiddleClickToolUseBlock` and `BetaComputerMouseMoveToolUseBlock` all carry the same six fields.

The first field is `type`, whose value is `"tool_use"`, and `tool_use` is also its default. Next comes `id`, a string that must match the pattern `^[a-zA-Z0-9_-]+$`, which allows letters, digits, underscores and hyphens. The `name` field states the action, while `toolset_name` is `"computer"` in all of these blocks. The `input` field has a type specific to the action.

Only the sixth field, `caller`, is marked optional. Its type is `BetaToolUseCaller`, and the reference describes it as "Which party invoked the tool call: the model directly, or a server tool on its behalf."

The left click shows how the parts fit together. A `BetaComputerLeftClickToolUseBlock` has `name: "left_click"` and `toolset_name: "computer"`, and its `input` is a `BetaComputerLeftClickInput`. That input clicks the left mouse button at the (x, y) pixel coordinate it specifies. If `coordinate` is omitted, the click happens at the current cursor position. From one mouse block to the next, what changes is the value of `name` and the type of `input`; the fixed values of `type` and `toolset_name`, the `id` pattern and the optional `caller` stay the same.